A newly hired counsel at a retail chain is logging her first supplier dispute. She worries that she'll finish the paperwork and forget to tell employees to keep their emails.

The litigation-legal plugin in Anthropic's claude-for-legal repository connects those two steps. According to its `legal-hold` skill, the `/matter-intake` skill, which turns new matters into structured log entries, looks at this condition on the matter's log row:

```
legal_hold.issued == false
```

When the condition holds, no legal hold (a notice requiring preservation of documents) has been issued, and `/matter-intake` closes by offering to run `/legal-hold --issue`. Issuing too late is one of the failure modes that the `legal-hold` skill lists, and the offer raises the question as the matter opens. It is an offer, so she decides whether to proceed.